**Q: I'm new to this and curious how much I can personalize things. If I set up an agent in AgentPhone, what can I give it of its own?**

Four things: a number, a voice, a greeting and its behavior. AgentPhone is a connector listed in the Claude marketplace that gives AI agents their own phone line, and its agents capability lets you create agents that each have those settings of their own. The tools involved include `create_agent`, `get_agent`, `list_agents`, `delete_agent` and `list_voices`. The numbers that AgentPhone offers are US and Canada numbers. Agents are one of five capability groups in the connector, alongside phone numbers, messaging, calls, and contacts and usage.